**Old habit: I assumed every Claude compaction feature is configured under `context_management`. Is that where the on-demand one goes too?**

It isn't. On-demand compaction (beta header `compact-2026-09-04`) has its own request parameter:

```json
{
  "compaction": {"type": "summarize"}
}
```

`context_management` is where threshold compaction and context editing live, and the two parameters can't appear on the same request. Drop `context_management` from the call that asks for the summary.

A second restriction reaches past that call. The summary comes back as a signed `compaction` block that you resend on later turns, and threshold compaction (`compact_20260112`) can't run on any request carrying such a block. While your history holds a signed block, don't count on `compact_20260112` to shrink it.